**I read `distinct_session_skill_used_count` from every metrics block, and it's missing for chat. Aren't they all the same shape?**

They differ for chat. In rows from the Claude Enterprise Get Skill Usage endpoint (`GET /v1/organizations/analytics/skills`), `chat_metrics` covers claude.ai activity and reports `distinct_conversation_skill_used_count`. The session-named field, `distinct_session_skill_used_count`, belongs to `claude_code_metrics`, to `cowork_metrics`, and to each Office product under `office_metrics`, the Office Agent breakdown.

```json
"chat_metrics": { "distinct_conversation_skill_used_count": 0 },
"claude_code_metrics": { "distinct_session_skill_used_count": 0 },
"cowork_metrics": { "distinct_session_skill_used_count": 0 },
"office_metrics": {
  "excel": { "distinct_session_skill_used_count": 0 },
  "outlook": { "distinct_session_skill_used_count": 0 },
  "powerpoint": { "distinct_session_skill_used_count": 0 },
  "word": { "distinct_session_skill_used_count": 0 }
}
```

For Office Agent, read one level deeper, inside `excel`, `outlook`, `powerpoint` or `word`.